One certificate on a Claude Enterprise MCP tunnel can be explained by a certificate authority (CA) whose fingerprint is missing from your records, though that gap alone isn't enough. A running proxy must also possibly be serving the CA, and the situation must be one where the fingerprint command can miss a CA. Examples are a lost CA, a replacement that failed or is incomplete, and going back to the old CA. All three requirements together make up the tunnel check step "Allow for a CA that you have no record of."